A ticketing startup routes requests among several Claude models and wants its router to know which ones can handle jobs that use packaged file-building instructions.

Those jobs rely on Agent Skills, which run through the code execution tool in the Messages API. Agent Skills through the API support these models:

- Fable and Mythos: `claude-fable-5-2`, `claude-mythos-5-2`, `claude-fable-5-1`, `claude-mythos-5-1`, `claude-fable-5`, `claude-mythos-5`, `claude-mythos-preview`
- Opus: `claude-opus-5-6`, `claude-opus-5-5`, `claude-opus-5`, `claude-opus-4-8`, `claude-opus-4-7`, `claude-opus-4-6`, `claude-opus-4-5-20251101`
- Sonnet: `claude-sonnet-5-6`, `claude-sonnet-5-5`, `claude-sonnet-5`, `claude-sonnet-4-6`
- Haiku: `claude-haiku-5-5`, `claude-haiku-4-5-20251001`

The router can hold these twenty IDs as an allowlist for Skill jobs, copying them exactly, including the dated suffixes on `claude-opus-4-5-20251101` and `claude-haiku-4-5-20251001`. Each such request also names its Skills in `container` and includes the code execution tool in `tools`.